A technical lead is deciding whether a long-lived internal dashboard can depend on the JSON returned when her team checks Claude memory reorganization jobs. Her planning assumes that any API change will come with a deprecation period.

That assumption doesn't hold for this API. The jobs are dreams, asynchronous jobs in the Claude Dreams API that read a memory store and past sessions and write a reorganized version of the store. The Dreams API is in research preview: its request and response shapes are volatile and may change without the deprecation period that applies to stable endpoints.

For her dashboard, this covers the `BetaDream` object returned by `GET /v1/dreams/{dream_id}`, including fields such as `status`, `outputs` and `usage`, as well as the requests her team sends. She can build on the endpoint, but she should plan for those shapes to change without that period of notice.